# Worked example: a Delaware contract matter charted from the defense side

Suppose counsel runs `/claim-chart --civil`, using the skill from the litigation-legal plugin in Anthropic's claude-for-legal repository. The practice profile's `## Side` is `defense`, the active matter's `matter.md` names Delaware, the complaint pleads breach of contract and negligence, and the answer raises waiver and failure to mitigate.

The skill's instructions to Claude begin with posture. A `defense` setting defaults to mapping gaps and affirmative defenses, which means disproving or avoiding the elements, whereas `plaintiff` would default to proving the prima facie case. The default has to be confirmed against this matter before work starts.

Next come the claims. The two counts are charted separately, the state and court are identified, and the complaint and answer are loaded so the chart tracks what was actually pleaded.

Delaware then triggers a further rule. When `matter.md` or the profile's `## Company profile → Core jurisdictions` names Delaware, New York or California, which the skill calls the three most common commercial fora, Claude is to show the state formulation beside the baseline without asking first. For breach of contract, the skill's baseline has four elements (contract, performance, breach, damages), and its Delaware version has three: contractual obligation, breach and damages. Counsel picks between them, on the skill's reasoning that the user shouldn't have to teach it the local rule.

Waiver and failure to mitigate are both supported defenses, as are statute of limitations, laches, estoppel, unclean hands, release, accord and satisfaction, comparative fault, contributory negligence and assumption of risk. Each defense has its own elements, which the defendant must prove or, for some defenses, the plaintiff must negate once raised.